**`processQuery` in the TypeScript MCP client**

`processQuery(query: string)` handles one user query in the TypeScript "Build an MCP client" tutorial for the Model Context Protocol (SDK 2.0.0 or higher). It adds the query to `this.messages`, then loops, calling Anthropic's Messages API each turn and gathering the reply's text blocks in `finalText`. The tutorial sets `ANTHROPIC_MODEL` to `"claude-haiku-5-5"` and `MAX_TOOL_TURNS` to 10.

```typescript
this.messages.push({ role: "user", content: query });
const finalText: string[] = [];

for (let turn = 0; turn <= MAX_TOOL_TURNS; turn++) {
  const response = await this.anthropic.messages.create({
    model: ANTHROPIC_MODEL,
    max_tokens: MAX_TOKENS,
    system: SYSTEM_PROMPT,
    messages: this.messages,
    tools: this.tools,
  });
  // handle the response
}
```